**Audit flagged our credential removal as a history edit. Revert it?**

*We're making our Claude harness append-only so thinking stays valid. One flagged commit took a database credential out of a tool definition.*

Leave that commit alone. Claude's preserved-thinking check does treat a change to earlier content as an edit, but safety and privacy outrank keeping the reasoning, and a deliberate removal like this is not a defect. Confirm instead that it was complete. A secret, or personal data you must delete, has to be gone from `system`, from `tools`, and from each message and summary that contained it. The `thinking` and `redacted_thinking` blocks after its first appearance are deleted next. Yours was in `tools`, so none of the conversation's thinking blocks should be kept.